**Q: Listing Safety Cases fails. My colleague sees 403, I see 404, and our CI job gets 401. Three different bugs?**

Treat them all the same way. For a request that lists Safety Cases, a 401, a 403 and a 404 all lead to one fix: compare your setup with the Safety Cases API's access instructions, titled "Get access". Go through those steps one at a time for each environment (your machine, your colleague's and the CI job) and confirm that every step is complete.

This advice is for the list request. Requests to read a flagged message, called message reads, have their own fixes for 401, 403 and 404.